`ArchiveAgent` is not blocked by an IAM policy on Claude Platform on AWS that denies `aws-external-anthropic:Delete*`. Agents on the platform support archiving only and have no hard delete, so this action, which authorizes `POST /v1/agents/{id}/archive`, starts with a verb the wildcard does not match. Shutting off every write route under `/v1/agents` means denying `CreateAgent`, `UpdateAgent` and `ArchiveAgent`.